Smart-lock testers at a verified lab run an agent that does routine protocol checks and gets a second opinion from another model on odd results. The config file holds two model names. The engineer upgrading from Claude Mythos 5 changed only the first and is unsure what the second may be.

This setup is the advisor tool, which is in beta. The model doing the work is the executor, and the model it consults is the advisor. A Claude Mythos 5.2 executor needs an advisor whose `model` is one of two IDs:

- `claude-mythos-5-2`
- `claude-fable-5-2`

An older name left in the advisor slot, such as `claude-mythos-5`, doesn't qualify. Both names should change in the same edit: the executor becomes `claude-mythos-5-2`, and the advisor becomes either ID above. A Claude Fable 5.2 executor has the same two choices.